To help deploy Claude, an organization can turn to firms such as A.Team, Accedia, 3Pillar Global, 28Stone Consulting, 10K Advisors and 10Clouds Financial Institutions. The Claude marketplace's Service partners directory shows these six together in one group and gives each of them the same tier label, which is Select.